Creating a batch of PDF requests and collecting Claude's answers are separate steps. Code first submits the requests, in Python with `client.messages.batches.create`, then checks on progress, and fetches results only when processing is over. The workflow takes this form because the Claude Message Batches API handles its batches asynchronously.